**Worked example: one numeric field through clinical-note-extract**

Suppose that a user of the clinical-note-extract skill, from the healthcare plugin in Anthropic's anthropics/healthcare repository, wants a heart rate from a note, and that the schema gives this field a `range` check. The field is illustrative, while the handling below is what the skill specifies.

**What the worker emits.** The skill's output contract fixes the shape for each field, with `?` marking optional keys:

```
{value, span, location, presence?, temporality?, experiencer?, null_reason?, unit?}
```

For the heart rate, `value` holds the number, `span` holds the words of the note that state it and `unit` holds the unit. The worker reports only what it read.

**Span check.** Validation happens in the calling session, deterministically and without model judgment. Since the field is non-null, the step tests whether `span` appears verbatim in this note's source text and attaches `span_verified`.

**Field check.** For `range`, the step compares `value` with `[min, max]`, compares `unit` with `check.unit` and attaches `range_flag`. Had the field used a `date` check, it would have received `date_ok` after a test that the value parses as a date. A `pattern` or `enum` check would have added `check_ok`, and a field with another kind or with no check would have gained nothing at this stage.

**Verdict.** The heart rate is trustworthy only if its span was verified and the range check passed. Should the user need a kind of check that does not exist yet, the change is a new branch in validation, and everything upstream stays as it is.